A workplace technology manager has set an organization policy for Claude in Chrome. Her designers use the Code tab in the Claude desktop app, which offers them the same kind of browser tools, and she asks whether her policy reaches those as well.

Since Claude Code 2.1.321 it does. The release changed Claude in Chrome tools that are provided by an app running Claude Code so that they follow the organization's Claude in Chrome policy. The Claude desktop app's Code tab is the example given of such an app. For her designers on 2.1.321, the Claude in Chrome tools supplied through the Code tab are governed by the policy she already set for the organization, even though it is the app that provides them.